Forty agencies use a social-media scheduling tool whose captions come from Claude on Amazon Bedrock, and several have retained prompts and responses delivered to customer-controlled storage. The tool's on-call runbook covers outages and says nothing about keeping those agencies connected.

For Enterprise Frontier Safeguards (EFS), the feature those agencies use, three standing duties belong in the runbook:

- Track each end customer's approval status. An approved user profile, the record that identifies the customer to Anthropic, has `programs.efs.status` set to `active`.
- Use Anthropic's newest eligibility list, whose ID starts with `elst_`, for new end customers.
- Restore access within 24 hours if a key or bucket becomes unavailable.

After those 24 hours, the end customers who use that bucket and key can lose access to the models that EFS covers.